To tell the Claude API which agent's versions to return, a caller of the beta Managed Agents endpoint List Agent Versions places that agent's ID in the URL path, between `/v1/agents/` and `/versions`. In the curl example a shell variable supplies the string:

```
https://api.anthropic.com/v1/agents/$AGENT_ID/versions
```

This URL segment is the path parameter called `agent_id`, and the endpoint has no other path parameter.